Edits to `tools` or `system` deserve their own rollout plan in a Messages API migration to Claude Opus 5.6 (`claude-opus-5-6`). Which edits you need depends on your starting model, since each model has its own set of steps. Any step that touches either field belongs in new conversations. Making the same edit in a conversation that is already running might require you to drop the failing blocks. The SDK spellings vary: `system` is `system_` in Ruby and `System` in C# and Go, and `tools` is `Tools` in C# and Go.